**Where the accepted design of MCP tasks is recorded**

An implementer who needs binding requirements for tasks in the Model Context Protocol should read the current specification together with its changelog. A separate document preserves the design in the form in which it was accepted, without any later protocol changes. That historical record is SEP-2663 (Tasks Extension), an Extensions Track proposal dated 2026-04-27, submitted on behalf of the Agents Working Group and now at Final status. When the two differ, the current specification is the one to follow.